**Troubleshooting: undoing a bad change in a Managed Agents memory store**

**Symptom.** An agent in Claude Managed Agents (beta) replaced a good memory with bad content, or the memory was deleted, and you cannot find a restore call.

**Explanation.** No dedicated restore endpoint exists for memory stores. Rollback is assembled from memory versions, the immutable `memver_...` records that every mutation creates. They show who changed what and when, hold earlier snapshots you can inspect, and can be redacted.

**Fix when the memory still exists.** Find the version you want, retrieve it, and write its `content` back with update. In Python:

```python
versions = client.beta.memory_stores.memory_versions.list(
    store.id,
    memory_id=mem.id,
)
version_id = versions.data[1].id

version = client.beta.memory_stores.memory_versions.retrieve(
    version_id,
    memory_store_id=store.id,
)

client.beta.memory_stores.memories.update(
    mem.id,
    memory_store_id=store.id,
    content=version.content,
)
```

The list is ordered newest first, so index 1 is the entry before the most recent one.

**Fix when the memory was deleted.** Versions belong to the store, so removing a memory leaves them in place. Retrieve the snapshot the same way, then call create (`POST /v1/memory_stores/{memory_store_id}/memories`), which takes a `path` and `content`:

```python
client.beta.memory_stores.memories.create(
    store.id,
    path="/preferences/formatting.md",
    content=version.content,
)
```

**If the version is missing.** Both fixes depend on the snapshot still being retained. Past versions might be deleted once 30 days have passed. To be able to roll back further than that in future, export versions through the API while they are available and keep your own copies.